# Two allowlists side by side: Claude Platform and Claude Enterprise

Anthropic's IP allowlisting, currently in beta, exists for two kinds of organization. The check works the same way in both: the public IP address of a covered request is compared with a list of IP ranges, and an address that isn't allowed is denied. One list spans the entire organization, and the Admin API offers a way to change it from your own systems. A Claude Enterprise organization keeps its own list.

| | Claude Platform | Claude Enterprise |
|---|---|---|
| Threat it blunts | A leaked API key | A stolen user sign-in |
| Who sets it up | An organization admin or owner | Owners and primary owners |
| Examples of coverage | Claude Console UI; the Messages, Message Batches, Token counting, Models, Files, and Skills endpoints, with an API key or a Workload Identity Federation token | The Claude apps that the list covers |
| Admin API and Compliance API | Covered with a key that covers only this organization | Covered under the same condition |
| Privileged users off the list | Admins are blocked | Owners are blocked |
| Credential lifetime | Set a short key expiration or move to Workload Identity Federation | An Enterprise Admin API key doesn't expire |

**Lockout.** A person at a disallowed address sees a page titled **Your current network can't access this organization**. Each organization type has an optional way back in for its admins or owners. It opens the allowlist settings and nothing else.

**Lifetime.** Neither list limits how long a key stays valid, only where it works. On Claude Platform, a short expiration or the short-lived tokens of Workload Identity Federation are safer than allowlisting alone.